**Q: Writing a test fixture for the opening event of a Claude stream with web search turned on. Should it already contain text or a stop reason?**

No, it should have neither. The first event of a Messages API stream is `message_start`, and its message object has `"role":"assistant"`, the `model`, an empty `content` array, and `null` for both `stop_reason` and `stop_sequence`. Here is the event data from Anthropic's Claude Opus 5.6 web search example, with the ID shortened:

```json
{"type":"message_start","message":{"id":"msg_01G...","type":"message","role":"assistant","model":"claude-opus-5-6","content":[],"stop_reason":null,"stop_sequence":null,"usage":{"input_tokens":2679,"cache_creation_input_tokens":0,"cache_read_input_tokens":0,"output_tokens":3}}}
```

Keep your fixture's opening and closing usage separate. In this example `message_start` reports 2679 input tokens and 3 output tokens, while the `message_delta` event near the end of the same stream reports 10682 and 510.